**Options on `web_search` and `web_fetch` entries in Claude Managed Agents**

`web_search` and `web_fetch`, two tools of a Claude Managed Agents agent, gained site restrictions on August 19, 2026. The settings went on each tool's entry in the `configs` array of `agent_toolset_20260401`:

| Tool | Accepted settings |
|---|---|
| `web_search` | `allowed_domains` or `blocked_domains`, plus `user_location` |
| `web_fetch` | `allowed_domains` or `blocked_domains`, plus `max_content_tokens` |

The domain fields limit which sites the tool can reach.